**Monitoring website changes and crawling multiple pages from Claude**

Watching a website for changes, crawling several pages, interacting with a browser, running a structured research job and checking an account's credit usage are features that the Claude marketplace attributes to the Firecrawl plugin. The marketplace listing introduces them with the words "It also supports," placing them alongside the plugin's search and extraction functions. Firecrawl carries the tagline "Search and extract web data" and can be added to Claude.